**Q: We've got a Claude Enterprise org for staff and a Console org for our developers, both hanging off the same parent. Should I just throw everyone into one group in our identity provider?**

Consider a separate group for each instead. When more than one Claude or Claude Console organization is connected to the same "parent org," it is worth creating a unique group in your Identity Provider (IdP) per organization. In your case that means one IdP Group for the Enterprise organization and another for the Console organization.

The related feature is group mappings, which gives more control over provisioning, meaning how users are added to an organization. It is covered in the Claude Help Center guide "Set up JIT or SCIM provisioning," which addresses controlling which users are provisioned to each linked organization.